The Claude for Manufacturing supplier-quote-request skill has a fallback for when the quality clause set captured during the plugin's `onboarding` skill is unavailable. Quality clauses are the requirements a supplier must meet to ship a part. In that situation, Claude is told to list the clauses found on the current part record and flag the whole set as unverified. It is told not to assemble a plausible standard list from what plants usually require. The skill's reason is that a confidently wrong clause list is worse than an admitted gap, because the buyer will not re-check it.